The response fields `system_fingerprint`, `service_tier` and `logprobs` hold no data when an official OpenAI SDK calls Claude through the compatibility layer on the Claude API. Their support status is "always empty". Sending related request fields does not change this, because the layer ignores `logprobs`, `top_logprobs` and `service_tier` in a request. Code that depends on any of the three response values needs to handle their being empty.